**Q: What if my resumption token expires while the follow-up batch is still running?**

Experienced with Claude's Message Batches API, new to Resumable Messages. Tokens last 24 hours, and I can't control how long the second batch takes. Am I racing it?

**A:** You are racing only to create the batch. A resumption token in Resumable Messages (beta, header `resumption-2026-10-08`) must be valid at the moment the new batch is created, and nothing beyond that is required. The tight spot comes earlier. The 24 hours are counted from when that token's response completed, not from when its batch ended. A request that finished early in a long batch may therefore leave you a token that expires shortly after the batch ends. Submit the resuming batch as soon as you have the results.